The Messages API offers strict tool use, the `strict: true` tool setting that makes Claude's inputs conform to a JSON Schema, on seven platforms. They are the Claude API, Amazon Bedrock, Amazon Bedrock (bedrock-runtime), Claude Platform on AWS, Claude Models on Google Cloud (Anthropic managed), Claude Models on Google Cloud (Google managed) and Microsoft Foundry. The feature's status is stable on each of them.